**Is a Compliance API sandbox covering every endpoint something I can self-serve, or do I need to talk to Anthropic?**

It's a mix, in three steps:

1. **Claude Enterprise organization.** Contact your Anthropic representative to provision a Claude Enterprise sandbox organization. On an existing Claude Enterprise organization, the primary owner can enable the Compliance API directly in claude.ai.
2. **Claude Console organization.** Create this one yourself at `platform.claude.com`, using the same email address.
3. **Linking.** The primary owner of the Claude Enterprise organization links the two under a shared parent, using the **Merge organizations** section in claude.ai.

After linking, create the keys and start querying: an Admin API key for the Activity Feed, and a Compliance Access Key for the chat, file, project, and session endpoints.